Before anyone at his agency installs a third-party add-on, an operations manager named Devraj checks who built it and whether that identity has been confirmed. A colleague has asked for a Threads analytics tool from the Claude marketplace, and he wants that answer first.

For Threads Insights - Automations.app, the listing shows the developer tier as Verified. In the Claude marketplace, Verified plugins come from developers whose identity Anthropic has verified, so the label is a statement about who the developer is. The maker named on the listing is Automations.app. Devraj also notes where the plugin is filed so that teammates can find it again: Threads Insights - Automations.app appears under two categories, Marketing and Websites.